**One of my developers clearly used Claude Code all week, but none of it shows in the payments total. Where do I start?**

Begin in the Claude apps gateway's audit log. The gateway writes a `spend.metered` event for each request that counts toward spend, and a group's total is the sum of the `cents` field across events that carry that group in `billing_group`. Pull this developer's `spend.metered` events and pick out the ones with no `billing_group` field. Then check whether those events have a `billing_group_ignored` field. If it's `true`, your identity provider didn't send the group that the request named. If the field is absent, look at the developer's setup instead: the `attributionProject` setting, the Claude Code version, folder trust, and when they last signed in.